A product manager has started helping his team with release testing. He wonders whether he has to memorize a special phrase so that Claude draws on its instructions for the team's test platform, or whether talking about the platform is the intended cue.

In the Functionize MCP plugin from the Claude marketplace, the relevant piece is the skill named `functionize`. Its stated purpose is to "Operate and reference the Functionize Agentic Studio test platform and its conversational agent session." The skill's description also says when it applies: it is to be activated whenever the user mentions Functionize or the Functionize agent session. Going by that description, the manager should name Functionize or its agent session in his request, whether he wants to operate Agentic Studio or look something up about it.